The team behind a desktop transcription tool develops on macOS, Linux and Windows. One engineer copied a settings file to a Windows machine, put it where it lives on his Mac, and the Anthropic SDK never picked it up.

The Anthropic SDK looks for profiles, its named configuration files, in a configuration directory whose location depends on the environment. It checks `$ANTHROPIC_CONFIG_DIR` first. Without that variable, the directory is `~/.config/anthropic` on Linux and macOS and `%APPDATA%\Anthropic` on Windows.

So on the Windows machine, a profile called `dev` belongs at `%APPDATA%\Anthropic\configs\dev.json`. If the team prefers to choose the location itself, for instance a folder inside a build image, it sets the variable, which wins over the per-system default:

```bash
export ANTHROPIC_CONFIG_DIR=/opt/transcriber/anthropic
```